# Troubleshooting Claude Refusal Fallback on Fast Mode Requests

These symptoms appear when a request with `speed: "fast"` (fast mode) falls back to another Claude model after a refusal. Server-side fallback is run by the API; client-side fallback is run by the SDK middleware. An entry is one model in the fallback list.

**The whole request returns 400 with server-side fallback.** Look for an entry with `speed: "fast"` that names a model without fast mode. That value means fast only, and the mismatch fails the entire request. Remove the value or change it to `"standard"`.

**The earlier refusal comes back although a server-side entry was listed.** A `"fast"` entry cannot run when your fast mode limit on its model is 0 or reached, so you receive the previous refusal.

**The middleware's retry returns 400.** A client-side entry that omits `speed` retries at `"fast"`, which a model without fast mode rejects. Set `speed` to `null`. The middleware's extra send without `speed` follows a 429 or 529 error on that retry, and an entry marked `"fast"` stays fast only.

**Retries return 400 on Claude Models on Google Cloud (Google managed).** Check for the `fast-mode-2026-02-01` beta. A standard-speed request that carries it is rejected there, and the middleware would repeat it on the retry. Drop the beta, in your own retry code as well; fast mode works on that platform without it.

**Requests-per-minute usage is higher than expected.** In server-side fallback, one attempt that is refused at fast speed and then runs at standard speed uses two requests of that model's limit.